**Q: Bedrock started rejecting my Claude Code requests to Opus 5.6, while a colleague on another AWS account has no trouble. Why the difference?**

Compare the Amazon Bedrock data retention setting on the two accounts. Claude Opus 5.6 behaves differently depending on it:

* **Retention off:** if your account also hasn't been confirmed for zero data retention by Anthropic or AWS, Amazon Bedrock refuses requests to Opus 5.6. That matches what you're seeing.
* **Retention already on:** an account may have enabled it earlier, for example to use Claude Fable. Its prompts and responses are retained from the point Claude Code starts using Opus 5.6.

Your colleague's account may be in the second group, in which case their Opus 5.6 prompts and responses are being kept. It could instead be confirmed for zero data retention.